**Q: I thought Tab and Enter were the only way to work the mod buttons above the Claude Code prompt, but the arrow keys seem to move between them too. Did I misconfigure something?**

No, that's a default. The `AbovePrompt` keybinding context is active when the band above the prompt, or a button in it, has keyboard focus. In that context, Right runs `abovePrompt:next` just as Tab does, and Left runs `abovePrompt:previous` just as Shift+Tab does. Space is a second default key for `abovePrompt:press`, so either Space or Enter presses the focused button.

The band is the shared strip where mods draw their buttons, input fields and selects. To change these keys, add an `AbovePrompt` block to `~/.claude/keybindings.json`.